**Single-Item and Bulk Tools in the Kit MCP, Compared**

The Kit MCP, the Claude marketplace integration that connects Claude to a Kit account, lists its operations as named tools. Several jobs appear in two versions, one named for a single item and one that begins with `bulk_`.

| Job | Single-item tool | Bulk tool |
|---|---|---|
| Create subscribers | `create_subscriber` | `bulk_create_subscribers` |
| Add subscribers to forms | `add_subscriber_to_form` | `bulk_add_subscribers_to_forms` |
| Create tags | `create_tag` | `bulk_create_tags` |
| Create custom fields | `create_custom_field` | `bulk_create_custom_fields` |

The first two single-item tools belong to a group for adding and enrolling individual subscribers. That group also includes `add_subscriber_to_sequence`, whose name points to placing one subscriber in a sequence.

Four more bulk tools bring the bulk group to eight. Three of them concern tags: `bulk_tag_subscribers`, `bulk_remove_tags_from_subscribers` and `bulk_delete_tags`. The fourth, `bulk_update_subscriber_custom_field_values`, concerns the values that subscribers hold in custom fields.

On the single-item side, the tools that begin with `create_` reach well past subscribers, tags and custom fields. The Kit MCP also offers `create_broadcast`, `create_sequence` and `create_sequence_email`, along with `create_landing_page`, `create_product`, `create_snippet` and `create_webhook`. Counted together with `create_subscriber`, `create_tag` and `create_custom_field`, that makes ten tools with the `create_` prefix.

Reading the names gives a quick way to tell the two families apart. Bulk tools carry the `bulk_` prefix and plural nouns such as "subscribers", "forms" and "tags", while the `create_` and `add_` tools use singular nouns such as "subscriber", "form" and "tag".